**If I only receive a shortened note, does Claude lose detail on the next turn?**

*Also, can I rely on these notes to pass a shell command to the user word for word?*

With supported models such as Claude Fable 5.1, the text in a progress update block (beta, a `thinking` block between tool calls) is a summary of the note the model wrote. It normally runs a sentence or two, but don't build on that length. Nothing is lost to the model: when you send the block back, Claude gets the full note.

Because you see a summary, updates are the wrong channel for verbatim content. When exact text such as code must reach the user during a turn, give Claude a tool that sends the user a message.